Marta runs a two-person translation agency and is about to create a Claude Console organization. Her accountant has not yet sent her the company's tax registration number, and she wonders whether she has to postpone the whole sign-up until it arrives.

She can go ahead now. A Claude Console organization's tax or VAT ID can be supplied at either of two moments. The first is during sign-up, where an optional field appears if the address she enters is eligible for tax purposes. The second is any time after the organization has been created, when the ID can be added or updated. Once the number arrives, Marta logs in to her API Console account, opens the Organization page at platform.claude.com/settings/organization, enters the ID, and clicks "Save changes".